`allowed_ips` is a YAML list of CIDRs nested under `upstream:` in `config/mcp-proxy.yaml`, and it defines which upstream addresses the proxy of an MCP tunnel on Claude Platform (research preview) may dial.

```yaml
upstream:
  allowed_ips:
    - 10.0.0.0/8
    - 172.16.0.0/12
    - 192.168.0.0/16
    - 127.0.0.0/8       # loopback, for local testing only
```

The first three entries restate the RFC1918 default, which the list replaces once it is set. The last entry is loopback and is meant only for local testing.